**`claude_code_pr_steward_enabled` update (Compliance API)**

`claude_code_pr_steward_enabled` is an entry type in the `updates` array of a `claude_user_settings_updated` activity from the Claude Compliance API (`GET /v1/compliance/activities`). It records a change to the user's own PR Steward setting, which lets Claude look after their pull requests. Both `current_value` and `previous_value` are optional and boolean or null. A missing or null `previous_value` means that the user had saved no setting, so the organization's setting applied.

```json
{
  "type": "claude_code_pr_steward_enabled",
  "previous_value": null,
  "current_value": true
}
```